**Session JWT and IRSA once metadata is blocked (Claude Code self-hosted)**

The session JWT authenticates token exchanges against the organization's own token service, over allowlisted egress. It matters because a metadata-endpoint block in the session container also applies to the wrapper script and lifecycle hooks, which share that container. A file-based web identity, such as IAM Roles for Service Accounts (IRSA) on Amazon EKS, is the alternative. Behind a self-hosted Agent Proxy, a session JWT exchange needs a runner that registers directly. Claude Code self-hosted environments are in public beta on Team and Enterprise plans.